Building an Android app with custom real-time video sessions on Zoom has a dedicated skill in Anthropic's `knowledge-work-plugins` GitHub repository. It deals with native Android apps and the Zoom Video SDK, and it ships inside the partner-built Zoom plugin, a Claude plugin for Zoom integration work. The definition is stored at `partner-built/zoom-plugin/skills/video-sdk/android/SKILL.md`, where the frontmatter gives the skill's name:

```yaml
name: zoom-video-sdk-android
```